Switching a Messages API agent from one Claude model to another, for example from `claude-sonnet-4-6` to `claude-opus-5-5`, does not remove access to file-based memory across conversations. Every model supports the feature that provides it, the memory tool. With this tool, Claude asks for operations on files under `/memories` and the application carries them out, and its Messages API availability covers all models.